**What moves `updated_at` on a Slack channel in Claude Tag**

`updated_at` belongs to the channel object of the Claude Tag API (beta, Claude Enterprise only). Java and PHP name it `updatedAt`; C# and Go name it `UpdatedAt`. It moves when a setting changes through the API, in claude.ai or in Slack. It can also move for a change that no response shows. A later value is a reason to read the channel again and doesn't prove that a setting changed.